The conflicts gate in the `matter-update` skill, part of the claude-for-legal litigation-legal plugin, is labelled unbypassable. Before logging anything, Claude is told to look for the matter slug in `_log.yaml`. If the slug is missing, Claude refuses to log the update and routes the user to `/litigation-legal:matter-intake`. The reasons given are that intake runs the conflicts check and creates the matter workspace, and that no `history.md` exists to append to until the matter has been intaken.